Chunking text, embeddings, BM25 lexical search, reranking results and contextual retrieval are all taught in one part of Claude Academy's "Claude with Google Cloud's Vertex AI" course. That part also walks through the full RAG flow, then its implementation, and includes a lesson on a multi-index RAG pipeline. RAG abbreviates the module's title, which is "Retrieval Augmented Generation".